Claude for Google Workspace, Anthropic's beta add-on, gives Claude read access to the file it is opened in, including any selected text, cells or slides, plus connectors that the organization has enabled. Its access matches the user's existing Google sharing permissions, so it only reaches what that user already can. With Google's Sheets permission, Claude can also read, change and delete any spreadsheet the user can open.